**Q: Halfway through a chat we give Claude an extra tool when the user unlocks a feature. The system prompt and history stay the same. Why would caching suffer?**

The tool list sits in front of both. A Claude API request is rendered in the order `tools`, then `system`, then `messages`, and prompt caching matches the rendered prompt from its start. Adding a tool therefore changes bytes that come before your system prompt and before the whole conversation.

A change invalidates every `cache_control` breakpoint (a marker ending a cached prefix) at or after the changed position. That includes the breakpoint on your system text and any breakpoints in the message history, although you edited neither. To keep those breakpoints matching, the tool list has to stay byte-identical from one request to the next.